Staff at a travel agency start each Slack request to Claude with the same paragraph: quote prices in euros, keep answers short, list flight options earliest first. Whenever someone forgets it, the answers come back in a different shape. Claude Tag, which runs Claude in Slack, has **Custom instructions** for this: standing guidance that Claude reads in every session on a scope. A scope is a channel, a workspace, or the whole organization.

The paragraph gets entered once in the admin settings at `claude.ai/admin-settings/claude-tag`, for the scope it should cover; each scope has its own page on the **Channels** tab under **Claude's access**. After that, nobody has to paste it, because Claude reads it in each session there. Most controls in these settings need the Owner role or, on the Enterprise plan, the **Claude Tag Admin** permission.